`shared.exit_ticket` holds the closing task of a science lesson in `lesson.json`, the lesson file of Anthropic's `k12-lesson-plan-creation` skill (repository anthropics/k12-teacher-skills). It has a `student` prompt and an optional `teacher` collection note.

```
{student: <prompt>, teacher?: <collection note>}
```

The criteria for sorting responses are kept elsewhere. They form a `cards` block that Claude places in the lesson plan after pulling the exit ticket, and `example_lesson.json` shows how.